**Q: Claude Code in the terminal, Enterprise plan, HIPAA configuration applied. Covered?**

Yes, on two conditions. Under the HIPAA configuration (the organization setting that brings local-mode Claude Code and Cowork under the Business Associate Agreement, or BAA), terminal sessions are covered when the member signs in with their Claude Enterprise account and Claude Code connects directly to Anthropic, not through a cloud provider or gateway. Claude Code in the terminal is available to members whose seat includes Claude Code.

A Claude Console API key is a separate case. Those sessions run without the HIPAA configuration. They are covered through zero data retention (ZDR) when the Console organization has ZDR enabled, and not covered when it doesn't.